**`.name`, `.input` and `.id` on a `tool_use` block (Anthropic Python SDK)**

`.name`, `.input` and `.id` are attributes of a `tool_use` content block, the part of a Claude Messages API response that requests a tool call. `.name` identifies which tool to run. `.input` holds the arguments, read by key, as in `tool_input["title"]`. `.id` is the value that goes into `tool_use_id` of the matching `tool_result` block.

```python
result = run_tool(block.name, block.input)
tool_result = {"type": "tool_result", "tool_use_id": block.id, "content": json.dumps(result)}
```

`run_tool` is a function you write.